**Q: How does `chooseRestWebhookChain` tell REST from webhooks?**

It uses keyword matching. The function, which picks skills for a query in the REST + webhooks chaining guide of the partner-built Zoom plugin (in Anthropic's knowledge-work-plugins repository), lowercases the query and tests it against two regular expressions:

```ts
const q = query.toLowerCase();
const needsRest = /create meeting|update meeting|list users|rest api|\/v2\//.test(q);
const needsWebhook = /webhook|event|meeting\.started|participant|real-time update/.test(q);
```

REST counts as needed when the text contains `create meeting`, `update meeting`, `list users`, `rest api` or `/v2/`. Webhooks count as needed when it contains `webhook`, `event`, `meeting.started`, `participant` or `real-time update`. The two tests are independent, so "Create meeting and count each participant" sets both flags.